Kofi, a backend developer, tries to connect the Claude Code CLI to his employer's organization, and authentication stops with an email mismatch error. The same morning a marketer at his company signs in to Claude with Google and sees "Check which account you're signed in to".

Their employer provisions seats from Google Workspace with SCIM, which Enterprise plans and Console organizations can use. Both errors are known symptoms of a Google Workspace SSO/SCIM email mismatch, in which provisioning and SAML single sign-on send Claude different addresses for one person. The marketer's message appears when the SSO callback shows a different email than the one entered at login. Kofi's error appears during the Claude Code authentication flow and prevents him from connecting to the organization. An admin should compare the email attribute that SCIM sends with the one SAML sends in the Google Admin console.